**An oversized timeout broke startup when I passed it as a flag to our Claude Code self-hosted runner, yet the same duration in an env var started fine. Bug?**

That difference is expected. When a duration overruns its cap, the flag form makes startup fail with an error. The environment variable form isn't rejected: the runner clamps the value to the runtime's 32-bit timer ceiling, which is roughly 24.85 days.

For example, the `--*-min` flags cap at 10080 minutes (7 days), so `--kill-session-after-min 50000` stops the runner from starting. Setting the same span through `SELF_HOSTED_RUNNER_MAX_LIFETIME_MS`, which takes milliseconds, gets clamped to the ceiling instead. Self-hosted environments, where the runner executes cloud sessions on your hosts, are in public beta on Team and Enterprise plans.